**Read-only Bash commands that start no program on Windows**

On Windows, a read-only command that Claude Code issues through its Bash tool may never launch the programs written in it. `cat notes.txt | grep TODO` is one example: Claude Code can carry it out inside itself. This applies to some read-only commands, not all of them. When security or audit tooling depends on such commands running in Git Bash, the setting to use is this environment variable:

```
CLAUDE_CODE_DISABLE_IN_PROCESS_SHELL_READS=1
```